**Q: I set a Claude Code session to hold incoming messages from my other sessions. Is that queue unlimited?**

No, it's capped. Claude Code holds at most 100 incoming cross-session messages, the texts that Claude in your other sessions sends to this one. Past that limit it drops the oldest. With `crossSessionInbound` set to `hold`, Claude Code shows a notice for each message without delivering it and releases held messages if an `accept` later applies. If more than 100 have arrived by then, the earliest ones have already been dropped and won't be among those released.